# How to Run Data Room Due Diligence with Claude for Financial Services

A data room is the collection of documents shared for review during a deal. These steps take you from that collection to a written report.

1. **Create a project for the deal.** Claude's projects feature builds a knowledge base that Claude can reference across multiple conversations. Set up a separate project for each deal or investment thesis, keep different analysis phases in dedicated project spaces, and use clear naming conventions.

2. **Upload the source materials.** Add items such as 10-Ks (annual reports filed with the SEC), investor presentations and financial models.

3. **Ask for the key terms and risks.** Claude can process multiple documents in a single request, and it can work through hundreds of data room documents. Have it extract key commercial terms, financial metrics and risk factors, and identify material issues. It can also create data extraction templates and organize its findings for review.

4. **Move the numbers into Excel.** Claude extracts financial data from PDFs and documents into structured Excel formats. Typical inputs are CIMs (confidential information memorandums), PIBs (public information books) and data packs.

5. **Write up the results in Word.** Request a due diligence report with structured findings. Claude also drafts other Word documents: investment memos, committee presentations, market research summaries and portfolio update letters.

**Warning:** large files or numerous documents may exceed Claude's input limit. Keep this limit in mind when you decide how much of the data room to include in one request.